Reviewing requests for limit increases, finding members who are near their spend limit and flagging usage that changes rapidly can all be scripted and run at scale. Anthropic presented this approach on July 2, 2026 for organizations with limits to manage across many groups. In Claude Enterprise, the interface that turns these cost-control workflows into scripts is the Admin API.